**Command line for the `drop_block_probe.py` self-test**

`--self-test`, `--model` and `--yes` are the flags that start the self-test of `drop_block_probe.py`, the Python probe that checks whether the Claude API enforces preserved thinking (thinking blocks bound to the history before them) for a model such as Claude Haiku 5.5.

```text
python3 shared/preserved-thinking-migration/drop_block_probe.py --self-test --model <the target model id> --yes
```

In this form, the replay with an edited first message should come back with its thinking block dropped. Appending `--mode error` changes the expected outcome of that replay to a 400. Each run sends three billed requests.